Claude can cite the sources behind its travel recommendations when asked to. A prompt for this reads: "Include sources for your recommendations—which blogs, reviews, or websites you're pulling from." The citations serve two purposes for someone using a Claude-built itinerary: they help verify that a recommendation holds up, and they point to where more details can be found later.